**Q: I hit Cancel on a long tool call in the MCP Inspector. My server is an older one that uses `initialize`. What message does it actually receive?**

It receives a `notifications/cancelled` notification. A server you connect to with plain `initialize` is on what the Inspector calls a legacy connection, meaning the protocol as it was before the 2026-07-28 revision of MCP. On such a connection, that notification is how the Inspector stops a tool call that is still in flight.

Legacy is the default value of the per-server `protocolEra` setting, so this is the behavior you get unless you chose `auto` or `modern`. On a modern Streamable HTTP connection the signal is different: the Inspector closes the request's SSE response stream and does not send the notification.